The meeting-prep-agent component belongs to the Meeting Prep Agent plugin in the Claude marketplace. According to the plugin's listing, it builds a briefing pack before a meeting with a client or a prospect. The pack has four parts: relationship history from the CRM (the customer relationship management system), holdings and recent activity, market context, and a suggested agenda. The listing says to use it ahead of any client meeting.